Claude Sonnet 3.7, with the API model ID `claude-3-7-sonnet-20250219`, has reached the retired state on the Claude API, where requests to it fail. Anthropic deprecated the model on October 28, 2025 and informed the developers who were using it. The retirement date was February 19, 2026. For a replacement, Anthropic recommends `claude-sonnet-5-5`.